Aiko is building an internal browser for her museum's claude.ai chat list, with "next" and "previous" buttons. She is tempted to decode the token in each response and work out a page position from it.

In the Claude API's compliance endpoints, `GET /v1/compliance/apps/chats` paginates with cursors, which are values that mark a place in the results. For the next page she passes the `last_id` from the most recent response as `after_id`. For the previous page she passes that response's `first_id` as `before_id`.

```http
GET /v1/compliance/apps/chats?after_id=<last_id>
GET /v1/compliance/apps/chats?before_id=<first_id>
```

Both cursors are opaque strings. A client should not parse or interpret them, because the format may change without notice. Aiko stores each value exactly as received and sends it back unchanged.